Wei is building an inventory agent with the Agent SDK. Before each tool call, a function in his app checks a scheduling service to see whether the action is allowed. On days when that service responds slowly, the agent's tool calls don't run, although his function never returned a denial.

His function is an Agent SDK callback hook on `PreToolUse`, the Claude Code event that fires after Claude creates tool parameters and before the tool call is processed. When a callback hook on this event exceeds its timeout, the tool call is blocked. The slow lookup therefore stops the call without any decision from his code.

To get a deliberate outcome, Wei makes the callback return within its timeout, even when the service lags, and uses PreToolUse decision control to allow, deny, ask, or defer the call.